**Pre-deployment checking as a gate in MCP tunnel renewal**

The pre-deployment check examines a server certificate that you issued before it goes onto a Claude Enterprise MCP tunnel. It applies to every such certificate, and during a renewal it acts as a gate: continue only if the new certificate passes. The check is needed because the proxy can't detect a certificate that the tunnel doesn't trust. With such a certificate in place, the tunnel stack appears healthy even though each request fails.